The Zoom plugin's Authentication Guide, part of Anthropic's knowledge-work-plugins repository, compares three Zoom API authentication methods by use case and token lifetime. It lists User OAuth 2.0 for acting on behalf of users, with an access token that lasts 1 hour and a refresh token that lasts 15 years. Server-to-Server OAuth serves backend automation and issues tokens valid for 1 hour. JWT is marked deprecated, is associated with legacy integrations, and has a custom token lifetime.